“not in permitted organization” and “do not belong to a permitted customer” are two wordings of an error that a Google Cloud command can return while you link a project in Claude Platform's Verification Portal. Your Google Cloud organization admins need to allow the project to grant a role to Anthropic's verifier service account; the command names that account. Rerun the command afterward. Where the policy can allow only entire organizations, your Anthropic account team can give you the ID to allow.